**Questions and answers: checking structure and scenario logic in a dcf-model workbook**

The dcf-model skill in Anthropic's anthropics/financial-services repository tells Claude how to build and check a discounted cash flow (DCF) model in Excel.

*Is the structure check optional?*
No. It is mandatory before delivery. The workbook needs two sheets, DCF and WACC (weighted average cost of capital), scenario blocks for Bear, Base and Bull cases with assumptions across the projection years, a functioning case selector tied to the correct blocks, comments on all hardcoded input cells, and professional borders around major sections.

*Where do sensitivity tables belong?*
They go at the bottom of the DCF sheet, never on a separate sheet, and all their cells hold formulas.

*How is the case selector tested?*
Claude changes it and watches whether the consolidation column updates. That column draws one scenario's value with a formula like this, where `$B$6` is the selector:

```
=INDEX(B10:D10, 1, $B$6)
```

*What should a revenue formula point to?*
It should reference the consolidation column and not contain nested IF formulas. In `=D29*(1+$E$10)`, `$E$10` is the consolidated Year 1 growth rate. Claude also tests one free cash flow (FCF) formula to see that it uses the right assumption rows.

*Which broader habits back up these spot checks?*
The skill names four quality-control practices: verifying the math in more than one way, running sensitivity analysis to stress test assumptions, having another person review the formulas, and saving versions along the way.